**My dashboard maps models to limits by matching the group's label text. Seems fine so far. Any catch?**

There is one. In the Rate Limits API, part of Claude's Admin API, `group.display_name` is only a label: it might change, and it doesn't necessarily name every model in the group. The `models` list on the entry tells you which models share the limits.

Here is a case that label matching gets wrong:

```json
{
  "group": {
    "type": "model_group",
    "id": "rlg_01Hq7YkP3mZ9dTwRx4cVbN2s",
    "display_name": "Claude Opus 5.5"
  },
  "models": ["claude-opus-5-5", "claude-opus-5-6"]
}
```

The label says "Claude Opus 5.5", yet `claude-opus-5-6` is listed too, so in this example Claude Opus 5.6 and Claude Opus 5.5 draw on a single set of limits. Search `models` for your model string instead of parsing the label.